Having Claude work a desktop application, with the developer's program acting as the go-between, is called computer use. Learners in Claude Academy's "Tool use with the Messages API" who want to try it themselves must bring three things. They need the Claude Console API key required to try any technique in the course, a desktop in a container, and code of their own that drives it.